**How a zoom tool fits into a Claude API agent loop**

A zoom tool lets Claude ask for a magnified crop of an image when a detail is too small to read. The Claude Cookbook notebook on this pattern (published November 22, 2025) builds it with the Anthropic Python SDK, and three parts cooperate.

The first part is the loop. The beta helper `client.beta.messages.tool_runner` manages the exchange: each time Claude requests a zoom, the runner executes the Python zoom function and sends the enlarged crop back. It ends when Claude gives an answer or when `max_iterations` is reached, a limit that guards against runaway loops.

The second part is a pair of images. The program holds the full-resolution original, which supplies the pixels for every crop, and a copy resized by the notebook's `prepare_image()` helper to exactly the size Claude sees. That copy's size defines the coordinate space. The `zoom` function is a closure over both lists:

```python
originals = images
views = [prepare_image(image) for image in originals]
```

The third part is the prompt, which tells Claude what pixel space it is in. A text block such as `Image 0 (1325x777 pixels):` comes before each image, and the question text declares that coordinates are absolute pixels measured from an origin at the top-left corner.

The notebook checked the cropping helper, `handle_zoom()`, by hand before giving the tool to Claude. Its chart measured 1325x777 and needed no resizing, so the view and the original had the same size. A request for the top 30% of the chart cut out a 1325x233 px strip, which came back enlarged to 2576x453 px.